**How Claude Code addressed API size limit errors for images**

An image sent through Claude Code could trigger an error by exceeding the API's size limit. A release on June 24, 2025, numbered 1.0.28, set out to prevent that kind of failure. Its approach was to change the image ahead of time: Claude Code started resizing images before upload.